**Q: Our gateway started printing a warning on boot after an update. Later a different warning showed up once and never came back. What are these?**

They may be the two gateway warnings that Claude Code 2.1.268 added on September 10, 2026. The first is a startup warning, shown when `access_control.allow_cidrs` is empty. The second is a one-time warning, shown the first time a request reaches the gateway from a public address, which explains why you saw it only once. For the boot message, check whether `access_control.allow_cidrs` has any entries, because an empty value is what triggers it. The one-time message tells you that a request did arrive from a public address.